An engineer at a freight-tracking company is onboarding a new teammate who will build a shipment-summary feature with Claude. He knows the teammate needs access, but he can't tell where to assign it: on the Google Cloud project, on a workspace, or on the Anthropic organization.

With Claude Models on Google Cloud (Anthropic managed), granting and checking happen in different places. IAM roles, which are bundles of permissions, are granted on the Google Cloud project. When a request arrives, the required permission is checked on either a workspace or the Anthropic organization.

So he assigns the role on the project. For the teammate's work, `roles/claude.user` fits, because it holds every permission on workspace resources, including `messages.create`. Permissions checked on the Anthropic organization, such as `usageAnalytics.list`, come only with `roles/claude.admin` among the predefined roles.